**Q: My understanding is that the Zoom Video SDK is just the Meeting SDK with the logo removed, so I'd keep every Zoom meeting feature. Right?**

No, the feature set differs too. The custom video guide in the partner-built Zoom plugin for Claude (in Anthropic's knowledge-work-plugins repository) compares the two SDKs on four points. The Zoom Meeting SDK uses Zoom's UI, carries Zoom branding, delivers Zoom meetings and includes full Zoom features. The Zoom Video SDK uses your custom UI and your branding, delivers video sessions rather than Zoom meetings, and offers core video features only.

Choosing the Video SDK therefore trades the full Zoom feature set for control over the interface and brand, while the Meeting SDK keeps the complete features inside Zoom's own interface.